**Q: If my TRES org has lots of low-severity issues, will the cost basis skill have Claude list each one line by line?**

It will not. The tres-cost-basis skill in the TRES Finance plugin for Claude Code tells Claude to group financial issues (problems found during cost basis calculation) by severity, present the HIGH ones first, and summarize the LOW ones as a count. The skill's reasoning rests on the most common pattern: a handful of HIGH severity `missing_fiat` issues, where a sub-transaction lacks a fiat price, alongside many LOW severity `result_was_rounded` issues, which record minor rounding during calculation.